**Q: "Net current state" table in amendment-history: which columns?**

There are four: Provision, Current position, §Ref and Last changed. The table belongs to Mode 1, the summary of all changes, in the amendment-history skill of the commercial-legal plugin in Anthropic's claude-for-legal repository. The template looks like this:

```markdown
| Provision | Current position | §Ref | Last changed |
|---|---|---|---|
| [clause] | [plain English summary] | §[X.X] | Amendment N, [date] |
| [clause] | [unchanged from base] | §[X.X] | Base agreement |
```

Last changed names the amendment and its date when a clause was modified. For a clause that no amendment changed, it reads "Base agreement".